**Finding Managed Agents on the Anthropic Go client**

*Autocomplete on `client.` isn't showing me agents or environments. Where is Claude Managed Agents in the Go SDK?*

Go one level down, into the `Beta` namespace. Agents are at `client.Beta.Agents`, environments at `client.Beta.Environments`, and sessions at `client.Beta.Sessions`.

The parameter types follow the same convention and start with `Beta`, so type `anthropic.Beta` to find them. Examples are `anthropic.BetaEnvironmentNewParams` for a new environment, `anthropic.BetaAgentNewParams` for a new agent, and `anthropic.BetaSessionNewParamsAgentUnion` for naming the agent that a session runs.

```go
environment, err := client.Beta.Environments.New(ctx, anthropic.BetaEnvironmentNewParams{
    Name: "my-dev-env",
    // Config: ...
})
```

If a name you need isn't obvious, check the Go SDK repository rather than inferring it.